**We're adding a second Kubernetes cluster to a Claude Enterprise MCP tunnel that uses "Your own CA". I assumed every cluster needs a fresh CA. True?**

It isn't required, because several clusters can share one certificate authority (CA). You can reuse a CA when three conditions hold: you created it for this same option, it's active on the tunnel, and setup hasn't refused it. In that case, take its `ca.crt` and `ca.key` and skip two steps, creating the CA and adding it to the tunnel with an Owner. You still set `caSecret: tunnel-ca` in the `certificates` block of `values.yaml` and create the `tunnel-ca` Secret from those two files. When that Secret exists, delete your working copy of `ca.key`.